**Linked billing sample credentials at a glance**

Linked billing samples (beta, Claude API; the feature bills requests to a customer's Claude organization) take a different credential for each kind of call. The operator service account is the identity that the developer's back end uses.

| Call | Credential |
| --- | --- |
| SDK and CLI | The operator service account's federation settings in environment variables, with the federation JWT's file in `ANTHROPIC_IDENTITY_TOKEN_FILE` |
| cURL to the Claude API | The service account's access token in `ANTHROPIC_AUTH_TOKEN` |
| `auth.claude.com` | A client assertion JWT |

Every sample also needs the app's client ID and redirect URI, found on the app's page in the Claude Console.